**Q: When the tax-prep skill in Anthropic's small-business plugin runs in `both` mode, the 1099 work comes before the quarterly estimate, correct?**

Correct. The skill tells Claude to do 1099 prep first, because that work generates the action items with the earliest deadline, and then the quarterly estimate. It also tells Claude to say where the number came from, for example: "This estimate is built on closed books through June 30, not the raw register." The skill's sample for Okonkwo Mechanical shows how an estimate names its basis: "Q3 estimate: USD 7,240, due September 15. Built on USD 92,000 YTD net through the June close. Assumes a 22% bracket and sole proprietorship — confirm both with your accountant."